Someone who keeps funnels, contacts, courses and store data in ClickFunnels may want to view, create or update that material by talking to Claude. The Claude marketplace lists an option for this purpose. It is the ClickFunnels connector, which connects Claude to the person's ClickFunnels account and lets the work happen as a conversation.